**Per-call nonce for fair prompt cost comparisons**

A per-call nonce is a value that is unique to each request. The Claude Cookbook cost optimization guide (August 2026) prepends one to the system prompt when comparing prompt variants on cost through the Claude API, so that every variant starts cold and only the prompt differs. Its Python helper uses a nanosecond timestamp, placed ahead of the shared system prompt `MEMO_SYSTEM`:

```python
import time

def memo_system(suffix=""):
    """Per-call nonce so every variant starts cold; only the prompt differs"""
    return f"(output demo {time.time_ns()})\n\n" + MEMO_SYSTEM + suffix
```